**Q: I'm new to Zoom Apps and keep seeing "Collaborate mode" mentioned. In plain words, what does it do for the people in a meeting?**

Collaborate mode gives a Zoom App real-time shared state across all meeting participants. The `zoom-apps-sdk` skill of the Zoom plugin, a Claude plugin in Anthropic's `knowledge-work-plugins` repository, describes it as "like Google Docs for Zoom Apps". Participants share one app experience simultaneously, so when one user makes a change, everyone else sees that change in real time. The skill's own small example is a shared counter: one participant increments the number, and the other participants' copies of the app show the new value.